**Reusing the chat pager on project files**

After exporting chats successfully, a developer at a robotics firm pointed the same paging helper at the files attached to a claude.ai project. The helper looks for `last_id`, finds none, and quits after one page. It also treats a short page as the end.

In the Compliance API for Claude Enterprise, project lists and attachment lists don't use the `first_id`/`last_id` cursors of chats and the Activity Feed. They return an opaque `next_page` token, which goes back as the `page` query parameter:

```bash
curl --fail-with-body -sS -G \
  "https://api.anthropic.com/v1/compliance/apps/projects/claude_proj_01KGp4eZNug9ri4kE35RSppq/attachments" \
  -H "x-api-key: $ANTHROPIC_COMPLIANCE_ACCESS_KEY" \
  -H "anthropic-version: 2026-10-21" \
  --data-urlencode "page=$NEXT_PAGE"
```

A page can hold fewer entries than `limit`, or none, while `has_more` is `true`. Continue until `has_more` is `false`.